`slack_channel_set_up_settings_conflict` marks one of two exceptions to a rule in the Claude Tag API (in beta, for Claude Enterprise organizations). The rule is that a `409` means none of your requested changes were made. A setup request, however, might have set the channel up, and it returns this code when that happens. The other exception concerns a channel shared across workspaces of an Enterprise Grid, where a change to the reply mode might have taken effect despite the `409`. Read the channel to find out.